**`toolPolicy` and approval of GitHub tools**

`toolPolicy` can change how GitHub tools are approved in Claude Desktop on 3P (third-party). Unless it says otherwise, a person approves each GitHub connector tool that changes something, either per call or, outside Code, per task. Tasks in Auto mode are handled differently, since the safety check makes the decision there. The GitHub connector is configured through an entry in `managedMcpServers`.